**Q: I'm new to Claude Code and keep seeing "extended context" mentioned. What is it, and when would I want it?**

Extended context is Claude Code's 1 million token context window, as opposed to a 200K window. It is meant for long sessions with large codebases, such as a lengthy refactor across a big repository.

Only models that support the 1M window can use it. Fable models, Sonnet 5 and later, Haiku 5.5, and Opus 4.7 and later run with it by default. Opus 4.6 and Sonnet 4.6 reach it only through their `[1m]` variant, and access to that variant depends on your plan. Don't confuse it with extended thinking, which is the reasoning Claude emits before responding.